Work happens in two places when a company ties its cloud to Anthropic: you act in the Verification Portal, and a cloud admin acts in AWS, Google Cloud, or Azure. You name the account, project, or subscription, the admin's short setup grants verification access, and verification completes the process. What comes out is called a linked cloud account. It has no self-service undo, and you can't reassign it to another Anthropic organization yourself.